**With source control connected, will the Engineering plugin's `/standup` walk through my code changes line by line? My team doesn't want that much detail.**

The skill doesn't ask for that. When a source control connector is available, the `/standup` skill in Anthropic's `knowledge-work-plugins` repository tells Claude to summarize code changes "at a high level". It also instructs Claude to pull recent commits and pull requests, and for pull requests it names three categories: opened, reviewed and merged. Your review work can therefore show up in the update alongside the code you wrote. These steps apply only if source control is connected; without it, you describe your work to Claude yourself.